A brand director limits who can open her team's Claude Design project for an unreleased campaign. Then a colleague outside the team mentions having seen one of the mockups, even though the project's sharing settings look unchanged.

Publishing is one thing to check. When a Claude Design project's content is published as a claude.ai artifact, a snapshot of one of its files becomes viewable outside the project's sharing settings. The Compliance API's activity feed records this as a `DesignProjectArtifactPublished` object, whose type is `design_project_artifact_published`:

```
GET /v1/compliance/activities?activity_types[]=design_project_artifact_published
```

Her administrator matches `design_project_id` (for example "design_proj_01HX...") to the project and reads `is_public`. True means anyone with the link can view the artifact after that call. False means it is not publicly viewable; by default, a newly published artifact is visible only to the person who published it.